Marisol leads support for a hotel booking service, and her agents take turns keeping one eye on the escalations channel all day. Most posts can wait an hour, but nobody dares look away in case the urgent one lands.

Claude Tag fits this job. Added to the channel as @Claude, it can assess each message when it arrives, route it to the owning team, and @-mention a person only for a P1, the urgent severity level that justifies a page. The team then spends less time watching.

To set it up, Marisol connects the ticketing tool, turns proactive replies on for the channel so that Claude acts without being tagged, and gives Claude triage as a standing responsibility. Her instruction says that only a P1 should mention a person.